**Fixtures in the Browser Use Demo's `conftest.py`**

`conftest.py` provides the key pytest fixtures, reusable pieces of test setup, for the Browser Use Demo in Anthropic's claude-quickstarts repository. `mock_streamlit` is the complete Streamlit mocking setup, and `mock_browser_tool` mocks `BrowserTool`. `sample_tool_result` offers various ToolResult configurations, `sample_messages` offers diverse message structures, and `edge_case_messages` offers messages designed to trigger edge cases. `mock_asyncio_loop` is a controlled event loop. `mock_environment` sets up environment variables, and `clean_environment` removes them.